A property management company wants tenants to read a repair policy before confirming a maintenance visit. Its developer pasted the 7,000-character policy, with Markdown headings and bullet lists, into the text above the confirmation form. In chat with Claude, the text appears as a single block and stops partway.

The form is an MCP elicitation request, which lets a remote MCP server ask the person for input during a tool call, and the text is the request's `message`. In a Claude chat conversation, on specification version 2026-07-28, the `message` is shown as one paragraph of plain text, so headings and lists don't give it structure. It should keep to 4,000 characters, because Claude can cut the rest.

The developer should rewrite the `message` as a short plain paragraph, with what the tenant must know and decide at the start, well within 4,000 characters.